The `Of` prefix marks the variant fields of a request union in the Anthropic Go SDK. A union is a value that can take one of several forms, and the SDK models it as a struct with one `Of` field for each form. Only one of those fields can be non-zero, and the SDK serializes that one. Here `OfBashTool20250124` is the chosen variant of `anthropic.ToolUnionParam`.

```go
tool := anthropic.ToolUnionParam{
	OfBashTool20250124: &anthropic.ToolBash20250124Param{
		Type: "bash_20250124",
		Name: "bash",
	},
}
```